**Q: AgentPhone connector: what does it cover?**

AgentPhone, a Claude marketplace connector that gives AI agents their own phone line, exposes five groups of capabilities over MCP, the protocol through which its tools are offered. The first is phone numbers, for buying and managing US and Canada numbers. Messaging comes second and covers threads, replies, media and group chats. The calls group places voice calls and provides full transcripts. The agents group creates agents with their own number, voice, greeting and behavior. The fifth group, contacts and usage, manages an address book and tracks message, call and number usage.